After every database query, a bike-share rebalancing agent receives an extra message from its developer's code: "Wait, look at those numbers." The trick is clumsy, and she wants one standing instruction instead. The agent runs on Claude Sonnet 5.5 through the Messages API.

Interleaved thinking, Claude's reasoning between tool calls, is already on by default there as part of adaptive thinking. Claude Sonnet 5.5 often skips it when the next call is obvious. A single line in the system prompt asks for more of it:

```text
After each tool result, reflect on what it shows and plan your next step before you act.
```

The sentence asks for two things after each result: a look at what came back, and a plan for the following step. Raising the effort setting is the other way to get more reflection.